Once a streamed catalog search finishes, the names of the tools it found can be read from the start event of the next content block. Each entry in the `tool_references` array looks like this:

```json
{"type": "tool_reference", "tool_name": "get_weather"}
```

The array belongs to a `content` object of type `tool_search_tool_search_result`, and a `tool_use_id` holding the `srvtoolu_...` ID ties it to the search call. Claude proceeds with those tools afterward. A client of the Claude API tool search tool spots this moment by watching `content_block_start` events for the block type `tool_search_tool_result`.